Mode reminders, standing consent in the tool description, journaling, and a verification wave are the reusable patterns in Claude's Python orchestration mode example. Reminders are mid-conversation system messages about the mode's state, on models and platforms that support them. Standing consent tells the model to run a workflow for substantive tasks without asking first. The verification wave is a second round of subagents that checks the first round's results. All four move into a production harness unchanged, and only the execution substrate around them becomes more robust.